"We have an iPhone app, but every request goes through our own server. Which client type are we?" The question comes from a team building a wine-cellar inventory app that wants users to log in with Claude accounts. For signing in with Claude, which is in beta, the deciding factor is whether the app has a back end, meaning a server that the team runs. Theirs does, so they choose a confidential client when creating the OAuth app in the Claude Console. The back end then authenticates the app in one of two ways. One is a client secret created in the Console. The other is a signed JWT called a client assertion (`private_key_jwt`), issued by an identity provider such as AWS, Google Cloud, or Kubernetes. A confidential client is also the only type that can add Linked billing.